**Asked to sign in again within three weeks in the Code tab**

Up to about one sign-in request a month is routine for local, WSL, and SSH sessions in Claude Desktop's Code tab. A second `Sign in again to continue` card inside three weeks, with no change of account, organization, or computer, calls for a version check. An older app should be updated, and an app that's already new enough but keeps asking is a case for support. The dividing version is Claude Desktop v5.11492.0.